**All 132 tasks, or a sample? (DeepResearch Bench II, Claude results)**

I want to know the sample size before I trust the cost numbers.

**Answer:** A sample. DeepResearch Bench II (Li et al., arXiv:2601.08536, 2026) contains 132 research tasks in 22 domains, each graded against binary rubrics derived from experts. When Anthropic measured Claude models on it on November 3, 2026, for its guidance on balancing cost and intelligence, it used 50 of those tasks. The subset drew from all of the benchmark's themes and was split evenly by language, half English and half Chinese. Each setting, meaning one model at one effort level, got 3 runs, and a run made one attempt per task.